**Reader questions: how far can EFS infrastructure be shared?**

*"We want to keep our cloud footprint small while adopting Enterprise Frontier Safeguards. What can we consolidate, and what has to stay separate?"*

Enterprise Frontier Safeguards (EFS), now in beta, requires customer-owned storage: a bucket in your cloud account that receives Sealed Safety Data, the encrypted form of prompts, responses and model reasoning. The answer depends on which layer you mean.

**The AWS account is shareable.** It can hold more than one connected bucket, and several Anthropic organizations can keep their buckets in it.

**The deployment definition isn't.** Every bucket needs its own CloudFormation stack or its own Terraform folder. Four buckets in one account means four stacks or folders.

**The bucket stops at the organization boundary.** Once a bucket is used, it is tied to one Anthropic organization. Each organization in a shared AWS account needs a bucket of its own, and that bucket has its own KMS key.

*"And if we want the opposite, a separate bucket for every workspace?"*

On Claude Platform and on Claude Platform on AWS, that works: select each workspace's bucket in the Claude Console. If those buckets sit in one AWS account, the rule of one stack or folder per bucket still applies. Google Cloud Storage is the case to be careful with. Anthropic limits how many buckets and workspaces it supports there, so talk to your Anthropic account team before you commit to a bucket per workspace.